**Three uses of the `input_transformations` array**

The beta header `thinking-binding-controls-2026-08-01` adds an `input_transformations` array to Claude API responses. It relates to the prefix check, which models with preserved thinking run to confirm that `system`, `tools`, and earlier messages are unchanged since a thinking block was produced.

**As a wiring check.** This Python SDK call uses adaptive thinking and asks the API to drop invalid blocks:

```python
client = anthropic.Anthropic()

response = client.beta.messages.create(
    model="claude-opus-5-6",
    max_tokens=16000,
    thinking={
        "type": "adaptive",
        "block_binding": {"prefix_mismatch_behavior": "drop_block"},
    },
    messages=[{"role": "user", "content": "How many minutes are in a week?"}],
    betas=["thinking-binding-controls-2026-08-01"],
)
count = len(response.input_transformations or [])
```

Here `count` is zero, since a first turn sends no thinking back.

**As an experiment.** Claude Fable 5.1, Claude Opus 5.5, Claude Sonnet 5.5, and Claude Haiku 5.5 may answer a failed check with a 400 error or with no error. To see which one a request gets, alter or add `system` in a conversation that holds a thinking block from one of them. Send it to that same model with the header and with `prefix_mismatch_behavior` unset. The answer is valid for that request alone.

**As a production monitor.** Send the header, leave the setting unset, and log the array from every response. The model's input stays the same. Every block that failed without an error and reached the model gets a separate entry with three fields: `type` is `"thinking_mismatch_allowed"`, `reason` is `"prefix_binding_mismatch"`, and `path` is a location such as `"messages.1.content.0"`.